`src/tau2/agent/llm_agent.py` is the file in Sierra's tau2-bench that Anthropic's eval-audit-and-sweep skill patches in order to vary thinking and effort during a sweep. The agent-side completion call, where the agent model is invoked, sits in this file inside `_generate_next_message`. Patching is necessary because, for the agent model, tau2's command-line interface exposes only `--agent-llm` and has no flag for thinking or effort. The skill belongs to the Picking the Right Model workshop.